**Briefing: why the Zoom plugin's iOS guide splits an app into layers**

*Subject.* The Zoom plugin is a partner-built Claude plugin, kept in Anthropic's knowledge-work-plugins repository, that helps with planning, building and debugging Zoom integrations. Its Meeting SDK skill has an architecture guide for iOS apps that use the Zoom Meeting SDK.

*The structure.* Four layers make up the guide's model: a UIKit/SwiftUI app layer, a meeting orchestration layer, an SDK adapter layer, and a backend signature/token service.

*The path through it.* The guide's reference flow begins at the iOS UI and passes to a Meeting Coordinator. It continues to a Backend Sign Service and finishes at the Meeting SDK.

*The reasons.* Under the heading "Why this split," the guide makes three claims for the arrangement:

- "Keeps security-critical logic server-side."
- "Stabilizes delegate/event ordering."
- "Makes upgrade drift easier to isolate."

The first claim is about where logic lives, and it puts the security-critical part on the server. The second is about the order of delegates and events, a delegate being an object that receives callbacks. The third concerns drift across upgrades, which the guide says becomes easier to isolate. It does not say that the split removes that drift.

*A point to notice.* A backend component is present in both descriptions of the app. The layer model lists it last, as the signature/token service, while the reference flow puts the Backend Sign Service third, directly before the Meeting SDK.